# Design note: responsibilities in a Claude Desktop rollout on Claude for Government

This note assigns four rollout decisions to the people who can carry them out.

**Device scoping belongs to the device management team.** A configuration profile fixes the Claude Desktop connection on each device it reaches. When some users need another connection, the team either scopes a different profile to their devices or leaves those devices profile-free for the single-machine path, where an administrator enters the bootstrap address (the address of Claude for Government) in the app's configuration window. Taking a profile off a device returns it to local control.

**Update policy belongs to the tenant administrator.** If the agency distributes updates itself, **Block automatic updates** on the Config page should be both on and locked, so that no lower level can switch updates on again. An organization owner's authority stops short of that: they can enable the setting for their own organization but can't lock it. The device team pairs it with `disableAutoUpdates` in the macOS and Windows profiles.

**Devices awaiting first sign-in belong to the deployment team.** Where automatic updates remain on, Claude Desktop 18.35363.0 or later makes no update check on a device with the agency's profile until its user has signed in to Claude for Government. Updating such a device earlier means deploying the new version by hand or through the management system.

**Acceptance belongs to a provisioned test user.** After sign-in, Claude should answer a message, the model picker should list the seat tier's models, and the user's product availability settings and any organization-managed connectors should show up. For an end-to-end test, set a short banner message on the tenant Config page and look for it across the top of the app. A successful sign-in with no settings points to the configured address, which should be re-checked.